**Q: Three segments stitched into one UGC video with QuickDesign. I assume captions go on after the stitch, not per clip?**

That's right. For multi-segment videos, the QuickDesign skill in the anthropics/claude-plugins-community repository instructs Claude to run `quickdesign video subtitle` once, on the final concatenated file, and lists subtitling each piece individually as something not to do. The reason is timing: one pass over the joined video keeps captions continuous, with no caption restart at the segment cuts. If the stitched output is `final.mp4`, the command is:

```bash
quickdesign video subtitle ./final.mp4 -o ./final-subbed.mp4 --wait
```